**Four mistaken beliefs about Claude hosting in Microsoft Foundry**

Every Claude deployment in Microsoft Foundry uses one of two hosting options, Hosted on Azure or Hosted on Anthropic, picked at the time the deployment is configured. These four assumptions about them are wrong.

**"Hosted on Azure means Microsoft operates the model service."**
Both options are Anthropic-operated services. The names describe the infrastructure under inference: Azure's in one case, Anthropic's in the other.

**"The recommended option carries every model."**
Hosted on Azure is the recommendation for most workloads, yet it offers only some Opus, Sonnet, and Haiku models. The complete set of Claude models available on Microsoft Foundry is found under Hosted on Anthropic. That option is the one for a workload that depends on a model hosted only on Anthropic, or on a feature available only when hosted on Anthropic.

**"Deployment type and hosting option can be combined freely."**
Claude in Foundry comes in two deployment types, Global Standard and US Data Zone Standard. Azure hosting supports both. Anthropic hosting supports Global Standard alone, so US Data Zone Standard is possible only with a model hosted on Azure.

**"With Azure hosting, Anthropic stores nothing outside Azure."**
For Azure-hosted deployments, prompts and completions are processed on Azure infrastructure, and retained content is stored there too, including content that Anthropic's safety systems flag for Anthropic's review. Operational data with no prompts or completions in it is handled differently. It is stored on Anthropic's systems outside Azure, and it covers items such as usage and billing data, identifiers, and safety classifier scores.